**The request ID in a refusal report**

The request ID is the detail to include when contacting support about a Claude API refusal. Support becomes the next step once a request has been reworded and is still declined, meaning that the response again has `stop_reason` set to `refusal`. Instructions for reaching support are at https://support.claude.com/en/articles/9015913-how-to-get-support.